# Choosing a Reading Method in PDF Tools

PDF Tools, a package for Claude Desktop and other local MCP hosts, avoids one brittle all-document operation. It offers page-bounded reads, text search, page renders and region renders, and the right choice depends on what the PDF contains.

**If you need particular pages of a PDF with a text layer,** read that range with `read_pdf_pages`.

**If you need to locate a term,** use `search_pdf_text`. Search results are snippets carrying page numbers.

**If you want Markdown,** use `convert_pdf_to_markdown`. It handles supported born-digital page ranges, as opposed to scanned ones. The output is deterministic, and gaps in coverage are stated explicitly.

**If the document is scanned or image-heavy,** render it. `render_pdf_page` produces a PNG of a full page and `render_pdf_region` produces one of a bounded region, which the host's or model's vision can then examine.

**If a `read_pdf_content` call finds nothing,** note how far its fallback reaches. When the selected extraction has no text, a rendered image of page 1 is returned when available. Raster (image-only) pages after page 1, and documents that mix text with raster content, are treated as potentially unrecognized by broad text reads. Those pages can be rendered individually.

**If you need OCR,** meaning text recognized from an image, the package does not currently supply it. The local runtime does not bundle OCR, and optional local OCR remains planned rather than shipped. Rendering and text recognition are kept distinct: a page or region render is a raster image, not OCR text.